Whether members can add MCP servers running on their own computer to Claude Desktop depends on the organization setting "Allow local MCP servers". To audit it through `GET /v1/compliance/activities`, read the logged value as the answer to "is this disabled?": a `current_value` of true says the setting is now off, whereas null or false says it is on, and `previous_value` works the same way. The Compliance API reports the change under the type `claude_desktop_local_mcp_servers_disabled`.